The moment a client connects to Lena's Model Context Protocol (MCP) server for a design-asset store, the server asks the user to open a link. It does this up front so the information is ready later, even when the user never touches the tool that needs it.

This is an unsolicited server-to-client request right after initialization, typically URL elicitation, where elicitation means the server gathering user input. SEP-2260, a Final MCP proposal created 2026-02-16, requires `elicitation/create` to be associated with an originating client request. It encourages implementers in Lena's position to perform the request lazily, within the scope of a client-to-server request that needs that information from the client. Lena removes the prompt from startup and sends it while processing the `tools/call` that actually depends on it. For changes made after SEP-2260 was finalized, the current MCP specification applies.